**Every Claude model went off after a small edit**

Minutes after a configuration update, staff at a marketing agency find that no Claude model is available in Claude Desktop on third-party (3P). The administrator, Owen, had meant to hide only the Opus models, and he wrote the value as plain text:

```json
{
  "deniedModels": "opus"
}
```

The `deniedModels` key, which turns off single Claude models in Claude Desktop 20.10192.0 or later, takes a list. If its value isn't a list, every Claude model is off until the value is corrected. Owen fixes the outage by putting the entry in brackets, which a single entry needs too:

```json
{
  "deniedModels": ["opus"]
}
```

With the corrected value, every Opus model is off and the other models are available again.